**`task_budget` decrements only on new material**

`task_budget` sets an advisory token total for an agentic loop, meaning everything Claude does in response to one user message. The feature is in beta on the Claude API (header `task-budgets-2026-03-13`). Two sources reduce the total: tokens Claude generates, and content Claude has not seen before. Conversation history that the client repeats on each follow-up request belongs to neither group. The payload therefore gets longer with every round trip, while the budget moves only by the fresh portion.